# Review comments on a travel-research agent's system prompt

The agent searches, compares options over many tool calls, and writes a long recommendation. It now runs on Claude Opus 4.8. The lines under review:

```text
After every 3 tool calls, summarize progress.
Write the final recommendation in our usual style.
```

**Line 1: try deleting it.** This is scaffolding, meaning an instruction added to force interim status messages. Claude Opus 4.8 already provides more regular, higher-quality updates to the user throughout long agentic traces, so run the agent without the line and look at what users receive.

**Line 1, follow-up: if the unforced updates miss the mark, describe them.** Should their length or contents turn out wrong for this product, the remedy with Claude Opus 4.8 is an explicit description plus examples. A possible replacement:

```text
Keep each progress update to one sentence that says what you found and what you will check next.
Example: "Found three hotels near the station; checking train times now."
```

**Line 2: re-test against the new baseline.** Prose style on long-form writing might shift with a new model. Claude Opus 4.8 tends to be direct and opinionated, with minimal validation-forward phrasing (wording that affirms the user up front) and sparing emoji use. Since this product relies on a specific voice, its style prompt needs re-evaluating.

**Line 2, suggested addition.** The brand voice is warm and conversational, so request that directly:

```text
Use a warm, collaborative tone. Acknowledge the user's framing before answering.
```

**Requested before merge:** one run with line 1 removed, and one recommendation generated with the tone instruction added, so the team can read both outputs.